**Terminals with a native newline key for Claude Code**

Anyone running Claude Code in Warp, Kitty, Ghostty, WezTerm or iTerm2 has a natively supported key for breaking a prompt across lines, and so does anyone on Windows Terminal from version 1.25 onward. That key is `Shift+Enter`. In a terminal outside this group, typing `\` and then pressing `Enter` gives multiline input, as it does in all terminals.